A librarian at a research institute receives a heavily cited drug landscape report and is puzzled that its closing reference list is short, and that a colleague's copy of another report has none. Both are expected for competitive maps from the asset-comps skill in Anthropic's anthropics/life-sciences GitHub repository.

The map cites with links inline, in its paragraphs, bullets and table cells. Its final heading, Sources, is a numbered list limited to two kinds of entry: reference-list citations and licensed records. Anything already linked inline is not repeated there. When there are no reference-list citations or licensed records, the Sources heading is left out entirely. To verify a particular efficacy or safety figure, the librarian should check the link beside it in the text or table, and use the numbered list for the remaining references.